The sensitivity label check in the Microsoft 365 connector, a Claude Enterprise plan feature for blocking chosen Microsoft Purview labels, runs at different points by item type. For a SharePoint or OneDrive file, the connector reads the label before it downloads the file, and it removes any short excerpt in Microsoft's search results before Claude sees it. For an email or attachment, the connector's server retrieves the item to read the label, then withholds it from Claude if it is blocked or its label can't be determined.